**Q: Could someone sketch the whole call, endpoint to body, for checking which old thinking blocks a Claude model would discard?**

Here is the shape. It tests preserved thinking, the check on models such as Claude Fable 5.2 that a replayed `thinking` block still follows the conversation that produced it. The feature control is in beta, so the header is required.

```http
POST /v1/messages
anthropic-beta: thinking-binding-controls-2026-08-01

{"model": "<target model>", "max_tokens": 4096,
 "thinking": {"type": "adaptive", "block_binding": {"prefix_mismatch_behavior": "drop_block"}},
 "system": ..., "tools": [...],
 "messages": [...]}
```

Fill `messages` with the full history and replay its thinking blocks verbatim. Put the model you are testing in `model`, and send `system` and `tools` exactly as production does. The `"drop_block"` value removes failing blocks and lets the request proceed.